**PrivCo Data: private-company intelligence as a Claude plugin**

PrivCo Data is a plugin in the Claude marketplace that gives Claude access to PrivCo's intelligence on private companies. A plugin, in this setting, is a bundle of components that a user adds to Claude together, and the marketplace listing carries an "Add to Claude" link for that purpose.

The bundle pairs tools with instructions. On the tool side are 17 MCP tools. MCP, the Model Context Protocol, is the standard through which Claude calls tools supplied by an outside server. On the instruction side is a skill, a set of written guidance that Claude can draw on for a particular kind of task. In PrivCo Data, the skill teaches Claude the filter semantics of the tools, meaning how their search filters are interpreted, along with the workflows for using them.

The 17 tools span two broad kinds of work. Some handle search, and four subjects are covered: companies, people, funding and deals. Beyond search, the tools also cover profiles, financials and contacts.

Two named components make up the plugin. The first is the Privco Data MCP server, which is listed as running on the user's own computer. The second is the skill, which is named privco-mcp-search. A user who adds PrivCo Data therefore gets both the server that supplies the 17 tools and the skill that explains to Claude how to use them.